Two freelance translators share an office. Kofi works on a Windows laptop and Inês on a Mac, and both would like Claude to open their desktop apps and click through repetitive steps. They aren't sure whether their machines and subscriptions qualify.

The capability they want is computer use, which lets Claude click, type, and navigate a person's screen. It is in beta for the Pro, Max, and Ultra plans, while Team and Enterprise plans don't have access to it at this time. It is available in Claude Cowork and in Claude Code inside the Claude Desktop application, and both macOS and Windows are supported. With one of those three plans, each of them can install the latest Claude Desktop from claude.com/download, enable computer use in Settings, and start a Cowork or Claude Code session. The feature comes with risks, so Anthropic asks people to review "Use Claude Cowork safely" first.